**Q: Is there a self-serve way to link Microsoft Foundry for user profiles, or do I have to email someone? What would they want from me?**

For a Claude in Microsoft Foundry deployment hosted on Anthropic, the link goes through your Anthropic account team. What gets linked is the organization that holds your Foundry resource. Send the team two values:

1. the Azure tenant ID of your Foundry resource
2. the ID of the organization that creates your user profiles, which is an organization on the Claude API

Then wait until they confirm the link. Sending one of that organization's user profile IDs (used to attribute requests to end customers) any earlier returns a `400`. If your deployment is hosted on Azure instead, contact the team before sending IDs at all.